An archived environment on the Claude platform cannot be updated. When a request to the beta Environments API tries to update one anyway, the response has HTTP status 400, and its details use the `BetaEnvironmentArchivedErrorDetails` type. The error code that identifies this situation is `environment_archived`.

```
error_code: "environment_archived"
```